**Adding a key to your own cloud environment**

Chloe is a backend developer and a member of an Enterprise organization. She runs Claude Code cloud sessions in a cloud environment of her own. When her project needed a new credential for an outside service, she could see the environment's list of secrets but could not change it, so she assumed the list was still read-only.

That limit was lifted. Claude Code 2.1.316 (October 31, 2026) changed network secrets for cloud sessions so that Enterprise members can add and delete them on their own cloud environments, instead of only viewing them.

Chloe adds the new network secret to her environment herself and deletes the one from a retired project. The change had two conditions: it was for Enterprise members, and it covered the cloud environments that are their own.